**Q: Minimum inputs to read a tunnel's CA cert with the Anthropic Terraform provider?**

Two, both required and both of type String, on the `anthropic_beta_tunnel_certificate` data source:

- `certificate_id`: the ID of the certificate, in the form `tcrt_...`.
- `tunnel_id`: the ID of the tunnel, in the form `tnl_...`.

The certificate ID alone is not enough, because the schema also requires the ID of the tunnel that the CA certificate is attached to. The prefixes help keep the values apart: certificate IDs begin with `tcrt_` and tunnel IDs with `tnl_`. The only other argument, `betas`, is optional. The provider (`anthropics/anthropic`) is in public beta.